# Worked example: three analysts in the Archil EDGAR demo

Suppose you want profiles of two companies and one executive. The Archil EDGAR demo in anthropics/claude-quickstarts mounts the whole SEC EDGAR insider-filing history as a directory inside Archil persistent sandboxes, and runs one analyst agent per subject on the data in place. With the disk seeded and `./start.sh` running, open another terminal:

```sh
./fanout.sh "Tesla" "Venture Global (NYSE: VG)" "Sanjit Biswas, CEO of Samsara"
```

Each argument, company or person, becomes one session on the agent and environment whose IDs are recorded in `claude-lock.json`. Meanwhile `start.sh` streams the log of every sandbox.

An analyst's job is to map the insiders, their roles and trades over time, and the other companies at which those people file. The insider transactions data sets make this possible: they hold every Form 3, 4 and 5 since 2006 in 80-odd quarters of tab-separated tables, each about 100 MB unpacked (10 MB zipped). For a person, `REPORTINGOWNER.tsv` gives CIK, name, relationship and title. Joining on `ACCESSION_NUMBER` leads to `SUBMISSION.tsv` for the company and `NONDERIV_TRANS.tsv` for what was traded, and from a company the walk continues to its other filers.

All three analysts read the same disk at once through Archil's shared mode, in which the mount is read-only apart from paths that a client checks out. `archil checkout` grants exclusive write access to one client, and every session takes only `reports/<session>/`. The Tesla analyst therefore cannot alter the filings or the other two reports, and it never waits on them.

Results appear in two places. The five-line summary is the session's last message, and `fanout.sh` prints the command to read it. The full report is written to `reports/<session>/report.md`, which any machine mounting the disk can read.